**Forum answer: "Can my GitHub Actions job manage federation issuers with an Admin API key?"**

> Our workflow runs the Anthropic Terraform provider against the Claude API. It deploys agents, and I want to add `anthropic_federation_issuer`. My plan is an Admin API key with `workspace_id` in the block. Federation through `ANTHROPIC_FEDERATION_RULE_ID` failed during apply.

The Admin API key will not do this job. Of the main organization resource types it covers workspaces, workspace members and external keys, so federation issuers are outside its range. A provider block that uses such a key also cannot set `workspace_id`.

Your federation failure has a known cause. By default on GitHub Actions the API accepts an identity token once, while `terraform apply` makes two connections, so the federation environment variables fail. Switch to a Workload Identity Federation profile and select it with `ANTHROPIC_PROFILE`. The profile saves the access token for the second connection.

You then need a scope for each kind of resource. The agents are Managed Agents resources and take a federation profile with `workspace:developer`. The issuer is an organization resource and takes a federation rule with the `org:admin` scope. Create that rule in the Claude Console, the only place that can, and target a service account whose `organization_role` is `admin`.

Since your workspace exists, both kinds can share the configuration. Add a second provider block with `alias = "admin"`, `organization_id` and a `profile` naming the organization-level profile, then point the issuer at it:

```hcl
resource "anthropic_federation_issuer" "github" {
  provider = anthropic.admin
  # arguments come from the resource's Terraform Registry page
}
```

Repeat `provider = anthropic.admin` on all other organization resources and on any organization data source. The provider is in beta, so expect breaking changes.